**Design note: a restart script for a long-running Claude Code agent**

**Context.** Our agent runs Claude Code in SDK mode with nobody watching. A script restarts it after a crash. Two failures matter: a session that dies mid-turn, and API capacity errors.

**Environment for Claude Code.**

```bash
export CLAUDE_CODE_RESUME_INTERRUPTED_TURN=1
export CLAUDE_CODE_RESUME_INTERRUPTED_TURN_MAX_AGE_MS=7200000
export CLAUDE_CODE_RESUME_PROMPT="Check the current state, then continue."
export CLAUDE_CODE_RETRY_WATCHDOG=1
export CLAUDE_CODE_RETRY_WATCHDOG_MAX_WAIT_MS=1800000
```

**Resuming.** The first line makes Claude Code pick up automatically when the prior session ended mid-turn, so the SDK need not re-send the prompt. To disable it, we unset it or set it to `0`.

**Staleness.** A restart may come long after the crash, so we cap the age of the last transcript message at two hours (v2.1.211 or later). Leaving the variable unset or at `0` would give most turns no age limit, with six hours for a turn that ended in an API error. A typo matters: a negative or non-numeric value yields a one-hour limit.

**Continuation message.** Our text replaces the default, `Continue from where you left off.` Claude Code sends it when it continues an interrupted turn instead of resending the prompt. The same text is used when a deferred tool call is resumed with `-p`. An empty string falls back to the default.

**Capacity errors.** The retry watchdog (v2.1.186 or later) is meant for unattended sessions and retries `429` and `529` errors past `CLAUDE_CODE_MAX_RETRIES`. Spend limits or exhausted usage credits can end those retries.

**Wait ceiling.** Unset, the wait is unlimited. We allow each API request 30 minutes (v2.1.295 or later), after which the next `429` or `529` capacity error ends it. The value must be a positive whole number in plain digits.